**"Prompt is too long" recovery**

"Prompt is too long" recovery was improved in Claude Code 2.1.281 for one kind of session: a session dominated by one very large first prompt. The recovery produces a summary, and the change affects how that first prompt is treated. It is now summarized on its own instead of being left out of the summary.